A developer of a podcast show-notes generator has a trick. She ends each Claude API request with the opening words of Claude's own reply, "Episode summary:", so that the model continues from there. She now plans to move from an earlier generation to Claude Sonnet 4.6.

This technique is a prefilled response: text that the developer writes into the last assistant turn of the conversation. Prefilled responses on the last assistant turn are no longer supported starting with Claude 4.6 models and Claude Mythos Preview, so her integration has to migrate to an alternative.

She removes the partial assistant turn from the end of the request. General migration advice for current models also applies, namely describing exactly what the output should contain, so she can state the wanted opening in her instructions:

```text
Begin the show notes with "Episode summary:".
```